`hosts` and `path_patterns` are two of the five fields in the `match` object of a Claude Tag domain entry, a Bundle rule that allows or blocks hosts; the others are `ports`, `methods`, and `condition`. A wildcard host in `hosts` makes the entry cover subdomains. Path patterns in `path_patterns` make it match only some paths. Entries are created through the Claude Tag API, a beta that is available to Claude Enterprise organizations only.